Each StockPilot workshop pull request reports both the technical solution and the attendee's feedback, using a body template with two headings:

```markdown
## My decomposition

- Subagent approach: <callable_agents | spawn_subagent | inline | other>
- Final eval score: <NN>%
- Tools I dropped: <list>
- Skills I enabled: <list>

## Workshop feedback

**Hardest part:** <their answer>

**One thing I'd change:** <their answer>

**Anything else:** <free text — leave blank if nothing>
```

Claude fills it in from the attendee's earlier answers, their diff and their score, and creates the pull request with `gh pr create --title "Workshop solution — <name>" --body-file -`. Both the template and the command come from the `submit-solution` skill in anthropics/cwc-workshops.